A code reviewer looking at a podcast-scripting tool notices that the beta header is attached in only one place: the helper that asks the Claude API to condense a long drafting session. Ordinary chat calls go through a separate client without it, even though they now begin with the summary.

That split is a bug. On-demand compaction is a beta, `compact-2026-09-04`, and its header has two required homes. The first is the compaction request, the call with `"compaction": {"type": "summarize"}`. The second is every later request whose `messages` include the `compaction` block, the signed summary that the first call returned.

Because the block stays at the front of the history on all later requests, each turn after the app adopts it needs the header. The tool's chat client should add `compact-2026-09-04` whenever the block is present.